Ravi works in a law school's IT office. A clinical professor emails him asking which kind of Claude account the clinic has, and he wonders why that matters for a drafting tool.

The question comes from the `cold-start-interview` skill in Anthropic's `legal-clinic` plugin (GitHub repository anthropics/claude-for-legal). Its first ethical precondition concerns account tier and data-handling terms. The skill states that Team, Enterprise, Work, Education and individual accounts have different guarantees about retention, use for training and subprocessor handling. The clinic therefore has to confirm two things: which tier it is on, and what the applicable terms say about client data.

Ravi can help by identifying the tier and locating the terms that apply to it. The answer is then documented in the plugin config, and this must be confirmed before any student uses the plugin on a real client matter.